A robotics lab builds its software on shared workstations with specialized toolchains, and the researchers' laptops can't compile any of it. People still start coding sessions in the Claude desktop app directly on their laptops, hit build failures, and message the lab's administrator, Wen, for help.

Wen can steer them with the Claude Code setting `disableDesktopLocalSessions`. It turns off Desktop Code sessions that run on the device itself. It does not shut down Desktop Code altogether: SSH sessions to other hosts remain available, and so do cloud sessions. Researchers can therefore keep using the desktop app by connecting over SSH to a lab workstation, where the toolchain lives.

The key is managed-only, so it takes effect from the settings the organization deploys. Writing it into a researcher's `~/.claude/settings.json`, or into a project or local settings file, is not a supported placement.